**Q: If I commit our Claude Code hooks to `.claude/settings.json`, nobody on the team can turn them off, correct?**

They can. Hooks (scripts that run before Claude acts and can allow, ask, or block) in the project's `.claude/settings.json` are shared through Git, which suits team hooks, but an engineer can switch them off, for example with `disableAllHooks` in their local settings.

Put non-negotiable hooks in managed settings, which the platform or IT admin owns. An engineer's own settings can't switch off a gate placed there. That is not an absolute guarantee, though. The gate script's own limits still apply (it runs with the session's environment, for instance), and so do the limits in how the managed settings are delivered.